**New parts and missing usage history (supplier-quote-request skill)**

The bid-comparability reference in Claude for Manufacturing's supplier-quote-request skill covers the case where usage history is unavailable or a part is new. It says that the quote request should say so instead of omitting the volume. Its example wording is "New part, no usage history, initial order 500, annual volume not yet established". A supplier can price against such a statement, whereas silence gives it nothing to price against and leads it to assume the worst.